Terminal login to a self-hosted Claude Managed Agents server goes through one application at one OpenID Connect issuer, even when `auth.issuers` lists several. Choose the issuer, then put the application's client ID in that entry's `login_client_id`, leaving it unset in the other entries. The login asks for the `openid` scope alone unless you change the list with `login_scopes`, a field that depends on `login_client_id` being set.